Whether a C# client should execute a custom tool requested in a Claude Managed Agents (beta) session depends on the call's evaluated permission. Immediate execution is only for "allow". "Ask" calls for an approval decision followed by a confirmation event. A denied call needs no reply from the client, because the server responds to it. Faced with a value outside those three, the loop refuses to run the tool and raises an `InvalidOperationException`. The event that triggers this logic is `BetaManagedAgentsAgentCustomToolUseEvent`, here named `call`:

```csharp
string? permission = e.EvaluatedPermission?.Raw();
if (permission != "allow" && permission != "ask" && permission != "deny")
    throw new InvalidOperationException($"Not running {call.ID}: its permission is '{permission}'");
```